Priya runs several Claude Code sessions for a payments refactor and keeps a sticky note of long session ids beside her keyboard. Whenever she wants to get back into one session or look at its logs, she copies an id from the note and often grabs the wrong one.

She can drop the note. Claude Code 2.1.290, released on October 5, 2026, added `claude attach <name>` and `claude logs <name>`, in which part of a session's name works in place of its id. If one of her sessions is named "payments-refactor", a fragment of that name is enough:

```
claude attach payments
claude logs payments
```

The full name is not required for either command. To confirm that her installation is 2.1.290 or later, Priya runs `claude --version`.